**Q: An API I need for my change to the Anthropic C# SDK doesn't exist on netstandard2.0. Can I just leave the feature out for that target?**

That isn't the approach the repository takes. Its CLAUDE.md says behaviour should be the same on every target, so compiling the behaviour out on one of them is what to avoid. There are two accepted routes when an API is missing on netstandard2.0. One is to use an equivalent that exists everywhere. The other is to add an internal shim, a small piece of code that supplies the missing API. The shim files in anthropics/anthropic-sdk-csharp are `src/Anthropic/Shims.cs`, `src/Anthropic/Core/HttpContentExtensions.cs` and `src/Anthropic.Bedrock/LocalShims.cs`.